Apps such as QuickBooks, HubSpot, Docusign, Calendly, Slack, Gmail, Google Drive, and Google Calendar can be linked to Claude through connectors. Once you have linked one in Claude, it can also be used by Claude Duet, the research preview that runs on your Claude account and works in your apps when you message it. Your Claude settings are the place to control that access. An invitation and a Pro, Max, or Ultra plan are required to use the preview.